**Why an instruction or effort level lapses after compaction**

An instruction given partway through a Claude API conversation on claude-fable-5-1 can cease to apply once older turns are compacted under the `compact-2026-09-04` beta, and a per-message effort level can lapse the same way. This happens when the entry carrying them was among the summarized turns and got folded into the summary. A tool change from the same entry is able to persist. Entries of this kind, with `role: "system"` in `messages`, are called mid-conversation system messages.